`plugin.json` is the manifest file in the example templates of the create-cowork-plugin skill, in Anthropic's knowledge-work-plugins repository. In each template it contains `name`, `version` set to `"0.1.0"`, `description`, and an `author` object with a `name` field. The full-featured example, `engineering-workflow`, adds a `keywords` array as well:

```json
{
  "name": "engineering-workflow",
  "version": "0.1.0",
  "description": "Streamline engineering workflows: standup prep, ticket management, and code quality",
  "author": {
    "name": "User"
  },
  "keywords": ["engineering", "workflow", "tickets", "standup"]
}
```